Claude Platform on AWS does not let you configure workspace geo, the data residency setting that determines where data is stored at rest and where endpoint processing happens. Claude Managed Agents sessions on this platform still have a defined value: they run with an effective workspace geo of `"us"`. That value is also the only workspace geo currently available.